A user message, a tool call paired with its result, and Claude's reply can all be read by a customer's team that holds its own bucket, provided the request led to a Safety Case (a record that team reviews). If the business serving the customer inserted wording into the user message, that wording is visible too. The readable copy of prompts and responses carrying these items is a Transcript in Enterprise Frontier Safeguards (EFS).